# Questions and answers: requesting Message Batch results from the Claude API

**Which call returns the results of a batch?**
Send a `GET` request to `/v1/messages/batches/{message_batch_id}/results`. Replace `message_batch_id` with the ID of the Message Batch, which is a string.

**Which headers does the endpoint define?**
It defines `anthropic-version` and `anthropic-workspace-id`. Each takes a string, and each is optional.

**What does a request with both headers look like?**
This call to Claude Platform on AWS sends both, along with AWS credentials:

```bash
curl https://aws-external-anthropic.$AWS_REGION.api.aws/v1/messages/batches/$MESSAGE_BATCH_ID/results \
    -H 'anthropic-version: 2026-10-21' \
    --aws-sigv4 "aws:amz:$AWS_REGION:aws-external-anthropic" \
    --user "$AWS_ACCESS_KEY_ID:$AWS_SECRET_ACCESS_KEY" \
    -H "x-amz-security-token: $AWS_SESSION_TOKEN" \
    -H "anthropic-workspace-id: $ANTHROPIC_AWS_WORKSPACE_ID"
```

**Does the response come back as one JSON object?**
No. It is a streamed `.jsonl` file with one JSON object per line, and each of those objects covers one request in the batch.

**Can line numbers be used to match results to requests?**
They cannot, because results may be given out of request order. Match them with `custom_id`, the ID that the developer supplied for each request.

**Will every line contain a Message?**
Only lines whose `result.type` is `"succeeded"` have a `message` field with a `Message` object. The type can also be `"errored"`, `"canceled"` or `"expired"`. The last two carry no field other than `type`, and they explain why the request was not attempted.